**Claude Cowork, Claude for Excel and Claude for Word in credit memo work**

The Claude Academy credit memo workflow gives each of three surfaces its own job. A first conversation with Claude, held in Claude Cowork, runs the ratio analysis and checks the borrower against credit policy. Claude for Excel then takes over cell edits to the spread (the underwriting workbook of the borrower's financials) while that workbook is open. Claude for Word drafts the credit memo last. Claude's part is pulling the spreads and running the ratios; the credit decision stays with the user.